Sometimes the model list can't be made readable: Amazon Bedrock list permissions are missing, or a gateway in `ANTHROPIC_BASE_URL` doesn't serve the list. A self-hosted Claude Managed Agents server on `bedrock` or `anthropic` would then refuse agents that name a newer model, returning `model is not supported`. You can still use that model without relying on the list. The way to do it is to add a model entry to the server's settings.